**Is it true that Claude Code can load a skill from an MCP server without asking me, even if the skill has changed since last time?**

Yes, in two modes. With the Skills over MCP beta, which lets an MCP server deliver its own skills, a skill can load without asking in Claude Code's auto mode, which is the default, and in bypass mode. That holds even after the skill changes. The exception is when an ask rule or the connector's Ask setting applies. In other modes, the skill needs approval before its first load and again for a new version.